**"Apply the change": the last step of finishing the egress policy**

"Apply the change" is the third and final step when finishing the egress policy of a running Helm install of a Claude Enterprise MCP tunnel. Two edits to `values.yaml` precede it: giving `networkPolicy.egress.anthropic` the forward proxy's IP ranges and port, and removing only the forward proxy from `networkPolicy.egress.mcpServers`. The step applies those edits to the running tunnel stack. All three steps wait for a passed check that each pod uses the forward proxy.